**Finding Zoom's explanation of a failed call**

To learn why a Zoom REST API call failed, a client reads the body of the response as well as its HTTP status. For instance, a failure can come back as `{"code": 300, "message": "Request Body should be a valid JSON object."}`. The number 300 sits in the `code` field and the explanation sits in the `message` field. According to `common-errors.md` in the Zoom plugin of Anthropic's knowledge-work-plugins repository, this JSON pair is the error response that Zoom returns on a failed API call.